**Q: I tried joining `claude_tag_user_id` to our claude.ai user IDs and nothing matched. Also, the per-person sums come up short. Why?**

In the legacy Claude Enterprise endpoint `GET /v1/organizations/analytics/user_usage_report` (scope `read:analytics`), `claude_tag_user_id` is a Slack user ID such as `U0123ABCDEF`, not a claude.ai user ID. It names the member that Claude Tag (Claude in Slack) usage is attributed to.

The shortfall comes from nulls. The field is null for usage that is not Claude Tag and for Claude Tag usage not attributed to a single user, for example `monitoring`, and `proactive` usage Claude initiated. Per-user rows can therefore sum to less than the Claude Tag total. It is populated only when `claude_tag_user_id` is in `group_by[]`, and it cannot be combined with `group_by[]=rbac_group_id` or the `rbac_group_ids[]` filter.